Financial modeling is one of the common use cases of Claude for Financial Services. The product generates financial models and also updates them, using real-time data, and it maintains full audit trails while doing so. Claude for Financial Services includes Claude Enterprise with specialized capabilities for financial analysis, and it is built for research and analysis, not investment advice.